A ferry operator's software supplier has two Claude features on its whiteboard. Passengers ask one about their crossings and get answers drawn only from their own reservations. The other is an onboard pastime that writes whatever a passenger dreams up. The supplier needs a way to say how they differ.

Anthropic's promptable or non-promptable classification, used before serving customers with Enterprise Frontier Safeguards (EFS) or zero data retention (ZDR) on certain models, asks whether end customers can get back whatever they ask for. Output is open-ended when they can have Claude produce almost anything, such as code, essays, or a video of any scene. Output is limited when they receive only what the product allows, such as catalog listings or answers about their own bookings.

The pastime has open-ended output. The reservations feature has limited output, provided the product enforces the limit, which makes it non-promptable even though passengers type freely.